Claude Opus 4.7 and Claude Opus 4.8 differ widely in the tool use system prompt that the Claude API adds automatically to requests with `tools`. Assuming at least one tool:

| Model | `tool_choice` `auto` or `none` | `tool_choice` `any` or `tool` |
| :---- | :---- | :---- |
| Claude Opus 4.8 | 290 tokens | 410 tokens |
| Claude Opus 4.7 | 675 tokens | 804 tokens |

No other listed model has counts as large as those of Claude Opus 4.7. Tool definitions and tool content blocks are not part of these figures.